Advisors lose trust by dodging underperformance, according to the instructions for one workflow in Anthropic's Claude for Financial Advisors plugin. For that reason, a portfolio that lagged its benchmark is not buried in the client review prep doc: the shortfall leads the Portfolio Review tables, opens the Talking Points, and comes with an honest explanation. The workflow that directs Claude to order things this way is the `/pre-meeting` skill.